**Q: I got Claude Ultra on my Android phone a while back and would like to stop it. My old phone still has the app but my new one doesn't. What are my options?**

There are two routes for a Pro, Max, or Ultra plan bought through Claude for Android. In the app, open the side menu, tap the gear (or your initials or photo) at the bottom, tap "Billing," then tap "Manage subscriptions" and follow the prompts in Google Play. Without the app on your device, you can unsubscribe using the Play Store resource "Cancel, pause, or change a subscription on Google Play." Cancel at least 24 hours before your next billing date to avoid the next charge.